**`wait_for_message` on the lead side**

`wait_for_message` is the messaging tool the lead agent uses to collect reports from spawned helpers in the Claude Cookbook recipe "Async multi-agent orchestration" (June 2026, Anthropic Python SDK). Called with empty input, it returns `woke: new messages` when a report arrives. In the sample run, with `MODEL = "claude-opus-4-8"`, the helpers finished at different times, so the lead called it three times and got one report each time.

```
[lead] wait_for_message({}) → woke: new messages
[lead] ← received from helper1: done, slept 1s
```